A client service specialist has three audiences for one quarter-end package. The client needs something polished, the adviser likes to reword a paragraph or two, and the client's accountant sometimes asks for the underlying numbers in a spreadsheet.

Step eight of the client-report skill, in Anthropic's anthropics/financial-services repository, names three outputs:

- A PDF report of 8-12 pages with firm branding.
- A Word document for customization.
- An Excel data appendix, which is optional.

The branded PDF suits the client, and the Word document is the one meant for the adviser's edits. Because the Excel appendix is marked optional, the specialist can include it for this household and leave it out for others. The branding applied to the PDF comes from the skill's first step, where the logo, colors and disclaimers are set as report parameters.